A developer of a travel budgeting app wants to predict which user messages will send the assistant out to the internet, so that the test suite covers those cases. The app uses `claude-opus-5-6` through the Messages API with the web search tool (`web_search`) in `tools`.

Given that tool, `claude-opus-5-6` searches when a request depends on information that is current, changing, or outside its training data. Four kinds of request qualify:

* Recent events, news or announcements, such as a newly announced rail strike.
* Current prices, rates, scores or statistics, such as today's exchange rate.
* Information about specific organizations, people or products that might have changed, such as an airline's baggage allowance.
* Explicit requests to search or look something up.

One test prompt per category gives reasonable coverage. The system prompt can shift this behavior toward more or less searching.